**Sensitive actions blocked for API keys by default (January 7, 2027)**

"Sensitive actions blocked for API keys by default" is a Claude Platform change dated January 7, 2027. It limits what API keys can do in a Claude Console organization: by default, they can no longer perform sensitive actions. Inviting members to the organization is one example of such an action.